Agency domains such as hca.wa.gov, mmis.georgia.gov, ahca.myflorida.com, tmhp.com and health.ny.gov stay the same even when the paths beneath them move, according to REFERENCE-DATA.md in the anthropics/healthcare fraud-detection skill. So if a state's Medicaid policy index URL no longer resolves, the advice is a web search for `<state> Medicaid provider manual`. The complete re-discovery procedure is written up in the skill's `CRAWL.md`.